**Exercise: trace the history list through one keep-tail compaction**

A Python chat program on the Claude API has finished five turns with `claude-opus-5-6`. Here a turn means one `user` message together with the assistant's reply, so `history` holds ten messages. The program uses keep-tail compaction (beta), which summarizes older turns and retains recent ones verbatim. `client` is an `anthropic.Anthropic()` instance and `SYSTEM` is the system prompt string.

```python
KEEP_TURNS = 2
split = -2 * KEEP_TURNS
older, recent = history[:split], history[split:]
summary = client.beta.messages.create(
    model="claude-opus-5-6",
    max_tokens=16000,
    system=SYSTEM,
    betas=["compact-2026-09-04"],
    messages=older,
    compaction={"type": "summarize"},
)
if summary.stop_reason == "compaction":
    history = [{"role": "assistant", "content": summary.content}, *recent]
```

**Questions**

1. What is `split`, and how long are `older` and `recent`?
2. Which role does the first message in `recent` have?
3. How long is `history` afterward?
4. In what order do messages go out on turn six?

**Answers**

1. `split` is -4. Two turns of two messages each put the cut four messages from the end, leaving six messages in `older` and four in `recent`.
2. It is a `user` message, the question that opened turn four.
3. That depends on the stop reason. When it equals `"compaction"`, the list has five entries: one assistant message holding the returned content, plus the four kept messages. With any other stop reason the assignment is skipped and all ten messages remain.
4. After a successful swap, the compaction block leads. Turns four and five follow exactly as they were stored, with any thinking blocks still in them, and the new `user` message comes last. This request also carries the `compact-2026-09-04` beta.